**Worked example: one Claude Managed Agents session, two GitHub repositories (PHP)**

A developer wants an agent to work on a web application whose frontend and backend live in separate GitHub repositories. In Managed Agents, a repository is mounted as a session resource, meaning an entry in the `resources` array passed when the session is created. The array accepts several `github_repository` entries, so one session can hold both codebases. The code uses the beta PHP SDK and assumes that `$agent`, `$environment` and `$vault` already exist.

```php
$resources = [
    [
        'type' => 'github_repository',
        'url' => 'https://github.com/org/frontend',
        'mount_path' => '/workspace/frontend',
        'authorization_token' => 'ghp_your_github_token',
    ],
    [
        'type' => 'github_repository',
        'url' => 'https://github.com/org/backend',
        'mount_path' => '/workspace/backend',
        'authorization_token' => 'ghp_your_github_token',
    ],
];

$session = $client->beta->sessions->create(
    agent: $agent->id,
    environmentID: $environment->id,
    asyncTools: ['type' => 'enabled'],
    vaultIDs: [$vault->id],
    resources: $resources,
);
```

Each entry is complete in itself, with a `url`, a `mount_path` and an `authorization_token`. The frontend is mounted at `/workspace/frontend` and the backend at `/workspace/backend`. A single-repository session has the same shape with one entry, for instance `https://github.com/org/repo` at `/workspace/repo`.

The vault in `vaultIDs` serves another purpose. A vault stores credentials for MCP servers, and here it holds the GitHub MCP credential, separately from the tokens on the two resources.

Later the developer issues a new token for the backend. They call `$client->beta->sessions->resources->list($session->id)` to find the ID of the backend resource, store it in `$repoResourceId`, and send the replacement:

```php
$client->beta->sessions->resources->update(
    $repoResourceId,
    sessionID: $session->id,
    authorizationToken: 'ghp_your_new_github_token',
);
```